**Q: I think the Zoom plugin's meeting dashboard example keeps people in the participants list after they leave and only flips a status. Have I got that right?**

You have. In the example (partner-built/zoom-plugin in anthropics/knowledge-work-plugins), the `meeting.participant_joined` webhook event adds `payload.object.participant` to the meeting's participants list with status `'in_meeting'`. When `meeting.participant_left` arrives, the handler finds that person by `user_id`, sets the status to `'left'` and records `leave_time`, without removing the entry.

```javascript
case 'meeting.participant_left':
  const p = meeting.participants.find(
    p => p.user_id === payload.object.participant.user_id
  );
  if (p) {
    p.status = 'left';
    p.leave_time = payload.object.participant.leave_time;
  }
  break;
```